An effort level can look more expensive than it is if the Claude session used to measure it changed effort along the way. On the Messages API, top-level effort shapes the rendered prompt, so the switch can invalidate cached content, and that noise lands in the effort arm's cost. Separate models do not share a cache either, because the cache is per-model. Grid cells (model and effort pairings) are thus assumed not to share cache, and the measurement rule is one fixed effort setting per measured session.